For large workspaces, omitting files that have no problems, returning compact JSON and taking an optional minimum severity are the improvements made to the diagnostics tool in the VS Code chat panel. In the same release, a link in one of Claude's replies that targets a Claude sign-in, connector or API address appears as text showing the address and does not open in the browser. Both changes shipped in Claude Code 2.1.319.